**A cleanup job that reports false failures**

Every Monday, a hackathon platform clears out the agent setups that teams made over the weekend. The nightly report flags each removal as an error, although the setups are gone. The script's check reads "status equals 200, or alert".

The check is wrong for this endpoint. In Claude Managed Agents (beta), those setups are environments, and DeleteEnvironment answers with HTTP 204:

```http
DELETE /v1/environments/{environment_id}
anthropic-beta: managed-agents-2026-04-01
```

Treating 204 as the success status fixes the report. The request also needs an `anthropic-version` header and an API key. With an SDK, the method is `client.beta.environments.delete` in Python and TypeScript or `client.Beta.Environments.Delete` in Go. Deleting is distinct from archiving, which uses `POST /v1/environments/{environment_id}/archive`, makes the environment read-only and cannot be undone.